An instructor preparing a workshop notices that a Claude Code plugin from her marketplace contributes nothing at all. She opens `/plugin`, goes to the **Errors** tab, and sees a message that begins `Plugin not loaded: its manifest` and continues with a path and `was not read`.

The manifest is the file at `.claude-plugin/plugin.json`. Claude Code has to confirm that a marketplace plugin's manifest is inside the plugin, and when it can't, it loads nothing from that plugin. If the plugin belongs to a local marketplace, the message means Claude Code also couldn't confirm that the manifest is inside that marketplace.

She should read the message to its end, because the closing reason states what Claude Code found, such as the place the manifest resolves to or an error code like `EACCES`.